**Why a request to a Claude Code plugin's language server fails after 60 seconds**

If a request to a plugin's language server goes unanswered and fails at the one-minute mark, Claude Code has reached its default wait of `60000` milliseconds per request. A plugin whose server needs a different allowance can state it as a positive integer of milliseconds in that server's config under `lspServers`. Doing so requires Claude Code v2.1.288 or later. The optional field that controls the wait is `requestTimeout`:

```json
"requestTimeout": 90000
```